A logistics company publishes its routing library as a Go module on its own domain, `go.example.com`. The agent that works on the dispatch app can't fetch it inside the restricted sandbox.

In a Claude Managed Agents (beta) cloud environment with `limited` networking, Go's module services fully serve most modules from well-known public hosts. A module from another host takes two steps. First, add its host to `allowed_hosts`, plus any other host that stores the module's code. In the Python SDK, the environment config's `networking` value becomes:

```python
{"type": "limited", "allowed_hosts": ["go.example.com"], "allow_package_managers": True}
```

Second, in each session, have the agent run this before fetching the module:

```bash
go env -w GOPRIVATE=go.example.com
```

Several hosts are separated with commas. `GOPRIVATE` stops Go from verifying the module against `sum.golang.org`, so it suits trusted hosts only, such as the company's own.